**Why "still working" in the text isn't enough**

Lena's travel-planning agent gathers group hotel quotes, which takes minutes. Her workaround answers the tool call with the text "Still working on it" and tries to send the quotes for the same call afterward.

On the Claude API, wording doesn't keep a call open. A call's first `tool_result` without a `status` field is its final result, no matter what `content` says, and the call then accepts no late results (further results for the same `tool_use_id`). To use async tools, the first result must carry `status: "running"`:

```json
{
  "type": "tool_result",
  "tool_use_id": "toolu_01",
  "content": "Started job 12. The quote search is still running.",
  "status": "running"
}
```

The tool must be a custom tool, the model must support async tools, and `tools` must include the wait tool, `{"type": "wait_20261101", "name": "wait"}`.